**Q: We sell a multi-tenant product on top of Zoom. My plan was to provision a separate custom Zoom MCP endpoint for each customer. Sound reasonable?**

The Zoom plugin's guidance says not to. In the partner-built Zoom plugin for Claude, in the anthropics/knowledge-work-plugins repository, the `zoom-general` routing skill lists this among its API vs MCP guardrails: "Do not design per-tenant custom MCP endpoint provisioning; Zoom MCP endpoints are shared at instance/cluster level." According to the skill, then, sharing happens at the level of the instance or cluster, and your design should leave out a step that creates an endpoint per customer.